A manifest states which `anthropic` versions a project asks for, but it doesn't show which one an environment really contains. To see the release of the Claude API's Python SDK that Python would import, ask the package directly from within the project's environment:

```bash
python -c "import anthropic; print(anthropic.__version__)"
```

The printed value comes from the `__version__` attribute. Together with the declared requirement, it establishes the starting point for an upgrade to 1.x.